Webhooks and event deltas both report activity in Claude Managed Agents, over different channels. Webhooks send notifications to your HTTPS endpoint when events occur in your Managed Agents resources, a change in a session's status being one example. Event deltas appear on the session event stream. They carry live previews of the agent's response text while the model is still generating that text.